**Our interface collapses tool results. Does Claude Fable 5.1 need to be told?**

Yes. Unless told, Claude Fable 5.1 might run commands to "show" the user output that your UI never displays. Whenever you send back tool output that is hidden, follow it with a turn-scoped system message: a `role: "system"` entry in `messages` with `clear_at: "next_user_message"`, which the API clears once a later user message exists. The feature is in beta and requires the header `mid-conversation-system-clear-at-2026-08-21`. Suitable wording:

```text
Only you see that command's output — the user's terminal shows at most a few lines of it. If the user needs to read any of it, put it in your reply.
```

Append a fresh copy each time hidden output goes back, and leave earlier copies unchanged.